**Q: Designing a database column for the outcome of each Claude batch request. Is a pass/fail boolean enough?**

A boolean loses information, because the Message Batches API reports four outcomes per request:

- `"succeeded"`: a message is available to read.
- `"errored"`: the request hit a validation error or a server error.
- `"canceled"`: the request was canceled.
- `"expired"`: the request needs to be resubmitted.

Every request in the batch ends in one of these, so a column that holds those four strings covers all cases. With the Anthropic Python SDK, the value sits at `result.result.type`:

```python
for result in client.messages.batches.results(message_batch.id):
    print(result.custom_id, result.result.type)
```

Since `"errored"` covers two causes, storing the error type too tells you whether to fix the request or simply retry.